**Worked example: a version-pinned session with async tools, and its trace link**

A developer using the Anthropic Go SDK has already created a Claude Managed Agents agent and an environment, held in the variables `agent` and `environment`. Agents are versioned, and the goal is a session that runs this exact version, has async tools enabled, and prints a link for inspection. The call is the beta method `client.Beta.Sessions.New`.

```go
session, err := client.Beta.Sessions.New(ctx, anthropic.BetaSessionNewParams{
    Agent: anthropic.BetaSessionNewParamsAgentUnion{
        OfBetaManagedAgentsAgent: &anthropic.BetaManagedAgentsAgentParams{
            ID:      agent.ID,
            Version: anthropic.Int(agent.Version),
        },
    },
    EnvironmentID: environment.ID,
    Title:         anthropic.String("Quickstart session"),
    AsyncTools: anthropic.BetaManagedAgentsSessionAsyncToolsParamsUnion{
        OfEnabled: &anthropic.BetaManagedAgentsSessionAsyncToolsEnabledParams{},
    },
})
if err != nil {
    panic(err)
}
fmt.Printf("Session ID: %s, status: %s\n", session.ID, session.Status)
fmt.Printf("Trace: https://platform.claude.com/workspaces/default/agents/sessions/%s\n", session.ID)
```

Pinning happens in `Agent`. The typed variant carries both an ID and a version, the latter wrapped in `anthropic.Int`. Go SDK 2.16.0 and earlier spell the field with a trailing s, `OfBetaManagedAgentsAgents`.

`EnvironmentID` takes the environment's ID directly, while `Title` goes through `anthropic.String`. Async tools are switched on by choosing the `OfEnabled` variant of `AsyncTools` with an empty struct.

After the error check, the returned session offers `session.ID` and `session.Status`. The ID completes the trace URL. The word `default` in that URL suits an API key in the Default workspace; for a key in any other workspace, the developer substitutes that workspace's ID.